# Troubleshooting: a policy message names `wsl:<distribution>` in Claude Desktop

**Symptom.** A user working in a Claude Desktop Code session in WSL (Windows Subsystem for Linux) sees a message about the organization's policy. Where a host name would normally stand, the message has `wsl:` followed by the distribution's name. The session still works.

**What it means.** Claude Desktop 18.19841.0 or later asked Claude Code whether it applies the Claude Desktop policy values, Claude Code said no, and at least one limit from the policy is missing from the managed settings in force. Claude Desktop lets the session continue in this situation and shows the message. The wording is shared with the policy status check for a remote host, which covers sessions over SSH. The difference is that `wsl:<distribution>` fills the host's place, which tells you which distribution needs attention.

**Fix.** Find the Claude Code managed settings that the named distribution uses, and set `parentSettingsBehavior` to `"merge"` there:

```json
{
  "parentSettingsBehavior": "merge"
}
```

**Confirm.** Ask the user to start a new session. That is the way to check a fix for a WSL distribution.

**If a `policyHelper` is involved.** Claude Code never merges Claude Desktop's values with the output of a `policyHelper`. Claude Desktop versions earlier than 19.56994.0 also report a replaced policy whenever a helper supplies the managed settings, and this includes WSL sessions. When the helper already returns every limit and the message persists, update to Claude Desktop 19.56994.0 or later.